**No suggested next step, and no switch for it**

Priya's company runs Claude Code through a third-party provider. At a meetup she watched someone press `Tab` to accept a next step that Claude Code had proposed after a reply. Her own sessions never offer one, and she finds no matching switch in `/config`.

She saw prompt suggestions, the follow-up prompts that Claude Code proposes from the conversation history. In interactive mode, Claude Code leaves them off by default and hides the **Prompt suggestions** toggle in `/config` when a session doesn't fetch feature flags. Sessions on a third-party provider or through a Claude apps gateway are examples, and Priya's is one of them.

The same default applies to a first session after an install or upgrade if its flags haven't arrived yet. Someone who has just upgraded can therefore see the toggle missing too.